**Claude Platform on AWS has "Claude Platform" right in the name, so our IP allowlist must cover it. Correct?**

No. Despite the name, Claude Platform on AWS is outside the Claude Platform IP allowlist, the beta feature that accepts covered requests only from IP ranges your organization trusts. Four offerings are excluded:

- Claude in Amazon Bedrock
- Claude Platform on AWS
- Claude Models on Google Cloud
- Claude in Microsoft Foundry

The allowlist doesn't apply to any of them, so requests made through them get no protection from it. When you map out which of your Claude traffic is restricted by IP address, leave these four out of the protected column.